**Q: My job description is "research the bug online, fix it in our repo, open a PR." What should I check in my Claude Managed Agents config so nothing is missing?**

Go through the job clause by clause and test five things:

1. **Actions:** each verb maps to an enabled tool or MCP server. Researching online needs `web_search` or `web_fetch` set to `enabled: true`. Opening a PR needs the GitHub MCP server, because the repo mount is filesystem-only.
2. **Credentials:** every MCP server and every repo mount has one.
3. **Network:** each external host is reachable under the environment's networking choice.
4. **Resources:** every file, repo or dataset the job mentions is mounted.
5. **Completion:** "done" is something that can be checked.

A config that passes all five is viable. Resolve any gap before running it.